**Large decks and a value nobody planned for**

Pitch decks at a film studio are heavy with stills, and many exceed 30 MiB. The developer of an asset tracker notices that these claude.ai uploads never show a Microsoft classification, and wonders what the code should do if an unfamiliar status arrives.

The Compliance API reports Microsoft Purview sensitivity labels, in beta for Claude Enterprise organizations, in `purview_sensitivity_labels`. A `type` of `not_checked` means Anthropic didn't read the labels, as with files over 30 MiB, or the read didn't finish. It says nothing about whether the deck has a label.

Any `type` other than `found`, `unreadable`, `not_applicable`, or `not_checked` should be treated as `not_checked`. In Python, where `psl` is the non-null object:

```python
KNOWN = {"found", "unreadable", "not_applicable", "not_checked"}
status = psl["type"] if psl["type"] in KNOWN else "not_checked"
```